With the Message Batches API, long-running Claude API work does not hinge on an uninterrupted network connection. The client polls for its results, which helps manage the risk of network issues. That matters because networks differ in reliability, and some might drop idle connections after a variable period. The Message Batches API is one of two options to consider for long requests, especially those over 10 minutes; the streaming Messages API is the other.